**What Claude Models on Google Cloud (Anthropic managed) shares with the Claude API**

Claude Models on Google Cloud (Anthropic managed) matches the Claude API in everything apart from the base URL, authentication and how the workspace is specified, with one exception. The `anthropic-version` and `anthropic-beta` headers are the same, as are the request body, streaming and the response. The exception concerns request size: the limit for Messages requests and Token Counting requests is lower than it is on the Claude API.